# Troubleshooting: finding which Claude organization setting changed for connectors and connected data

**Symptom.** Members of a Claude organization report that something involving connectors or connected data behaves differently than before, and you want to check whether an organization setting changed.

**Where to look.** Call the Compliance API at `GET /v1/compliance/activities` and inspect the `updates` array of each `ClaudeOrganizationSettingsUpdated` activity. A page can contain fewer than `limit` activities while `has_more` is `true`, so continue paging until `has_more` is `false`. Then match the report to an update `type`.

*Members can no longer send files to connectors.* Look for `connector_file_uploads_enabled`, which records changes to the setting that permits sending.

*Members can no longer get files from connectors.* That direction has its own entry, `connector_file_downloads_enabled`. A search for upload entries will not reveal a change to downloads.

*Skills that a connector serves are unavailable.* Check `skills_over_mcp_enabled`. It tracks the Skills over MCP setting, which lets members use the skills served by connectors.

*Searching across the organization's connected sources has changed.* The setting responsible is "Ask your org", and its changes appear as `ask_your_org_enabled`.

*Members cannot mark a query as trusted.* The Claude Data certified queries setting lets members mark queries as trusted so that Claude can reuse them. Its entry is `claude_data_certified_queries_enabled`.

**Reading a match.** All five entries use boolean values in `previous_value` and `current_value`, and either field is optional and may be null. A change to the downloads setting could look like this:

```json
{
  "type": "connector_file_downloads_enabled",
  "previous_value": true,
  "current_value": false
}
```